A solo developer prototyping a recipe-suggestion app sends her first Claude API calls without configuring anything about priority, and her organization has no capacity commitment. She asks how her traffic ranks against everyone else's, and whether she has to switch to something different once the app gains users.

Her calls run on the standard tier, the default service tier for all Claude API requests. A service tier is the level of service a request is handled under. On standard, the API prioritizes her requests alongside all other requests, with best-effort availability. No setting is needed to get it. Anthropic describes Standard as the tier for both piloting and scaling everyday use cases, so it fits the prototype and the grown app alike. Service tiers as a whole are a legacy feature.